Each entry in the Recommendations part of a report from the performance-report skill (Anthropic's Marketing plugin) carries five pieces of information. It says what to do and why, with the reason linked to a specific insight from the data. It rates expected impact as high, medium or low, and rates effort to implement on the same scale. It also assigns a priority of immediate, next sprint or next quarter.